**Q: Say I approve a batch of rollup rules in the TRES Finance plugin for Claude Code. How will I know which ones went through, and do they start working right away?**

Step 6 of the plugin's tres-rollup-rules skill tells Claude to color-code each rule's result from the create mutation. Green means created, with a `rollupRuleId` and no `validationIssues`. Yellow means created, with a `rollupRuleId` and only non-blocking issues, which Claude notes. Red means failed: an issue has `blocking: true`, there is no `rollupRuleId`, and Claude quotes the issue's `message`.

The rules do not take effect immediately. A new rollup rule, which consolidates repetitive sub-transactions into one entry per day or month, starts in `PENDING` status and activates on the next processing cycle.